**`autoModeEnabled` and Chat (Claude Desktop on 3P)**

`autoModeEnabled` has no effect on Chat conversations in Claude Desktop on third-party (3P). Whatever value the setting holds, auto mode is rejected for Chat, and so are other reduced-supervision modes. Every conversation in Chat, the surface for quick questions and drafting, always runs in the default permission mode.